Marek maintains a Windows app for remote music lessons, and its recording calls are scattered across several files. He would like one class that gathers them, and he wants to see what such a class should offer.

The Zoom plugin's Windows cloud recording example for the Zoom Video SDK, in Anthropic's knowledge-work-plugins repository, defines a C++ class named `RecordingManager`. Its header includes `<windows.h>` and `zoom_video_sdk_interface.h` and uses the `USING_ZOOM_VIDEO_SDK_NAMESPACE` macro. The constructor takes an `IZoomVideoSDK*`, the SDK instance. The public interface is:

```cpp
RecordingManager(IZoomVideoSDK* sdk);
bool StartRecording();
bool StopRecording();
bool PauseRecording();
bool ResumeRecording();
bool CanStartRecording();
bool IsRecording() const { return m_isRecording; }
void OnRecordingStatus(RecordingStatus status,
                       IZoomVideoSDKRecordingConsentHandler* handler);
```

Four methods control recording and two report status. `OnRecordingStatus()` is called from the delegate, the app's `IZoomVideoSDKDelegate` class that receives SDK callbacks, so Marek's delegate passes status updates along to it.